`browserFallback` lets LLM gateway and Amazon Bedrock sign-ins in Claude Desktop on 3P (19.28495.1 or later) move to the browser when the OS identity broker, the operating system's built-in Microsoft sign-in component, is missing, reports a fault, or can't use the `issuer`. Test brokered sign-in with this setting off before enabling it. A sign-in that falls back to the browser hides a broker fault.